`/crm-object-schemas/v3/schemas` is the HubSpot path under which custom object schemas are listed, read, created, updated and deleted. A schema includes `objectTypeId` (in the form `2-<n>`), `fullyQualifiedName` (in the form `p_<name>`), `properties`, `associations`, `primaryDisplayProperty` and `requiredProperties`. Once a schema is defined, says the HubSpot plugin's API reference in `anthropics/claude-tag-plugins`, its records are handled through `/crm/v3/objects/{objectTypeId}` or `/crm/v3/objects/p_{name}`.

```
GET    /crm-object-schemas/v3/schemas
GET    /crm-object-schemas/v3/schemas/{id}
POST   /crm-object-schemas/v3/schemas
PATCH  /crm-object-schemas/v3/schemas/{id}
DELETE /crm-object-schemas/v3/schemas/{id}
```